Archive and delete are separate operations on a Claude Managed Agents (beta) environment, and they treat sessions differently. Archiving turns the environment read-only, and the sessions that already exist on it carry on. Deleting has a condition attached: it works only when no session references the environment. In the Anthropic Java SDK both take the environment ID.

```java
client.beta().environments().archive(environment.id()); // read-only, existing sessions continue
client.beta().environments().delete(environment.id());  // only if no sessions reference it
```